**Q: My Zoom Video SDK Linux bot only cares about four or five events. I can override just those on the delegate and skip the rest, can't I?**

No. The video-sdk/linux skill in the partner-built Zoom plugin (anthropics/knowledge-work-plugins) warns that `IZoomVideoSDKDelegate`, the SDK's event interface, has many pure virtual methods and that all of them must be implemented. A pure virtual method is one that the C++ interface requires a subclass to supply. The skill puts the total at about 90 methods, with the complete list in `zoom_video_sdk_delegate_interface.h`. For events your bot ignores, write the override with an empty `{}` body:

```cpp
virtual void onUserManagerChanged(IZoomVideoSDKUser*) override {}
virtual void onVideoAlphaChannelStatusChanged(bool) override {}
```

Because callbacks vary between SDK versions, build the list from the header that ships with your version.